The Organization settings page in Claude Console, at `platform.claude.com/settings/organization`, is where an individual account sets up an organization. An individual Claude Console account must do this before using the Admin API, because such an account cannot create an Admin API key. A company that already has a Claude Console organization is able to use the Admin API with that organization.